# Decision Guide: Free or Paid ngrok for Zoom App Development

The Debugging Guide in the Zoom plugin for Claude (in the zoom-apps-sdk skill, in Anthropic's knowledge-work-plugins repository) treats ngrok as required for local work. Zoom Apps need HTTPS, and ngrok gives a local server an HTTPS tunnel. Running `ngrok http 3000` produces an address of the form `https://xxxxx.ngrok.io` for the developer to copy. What remains open is the choice of plan.

## The free tier

A free ngrok URL is different after every restart. Each time, four values in Zoom Marketplace, where the app is configured, must be updated:

| Setting | Value |
|---|---|
| Home URL | `https://xxxxx.ngrok.io` |
| Redirect URL | `https://xxxxx.ngrok.io/auth` |
| OAuth Allow List | `https://xxxxx.ngrok.io` |
| Domain Allow List | `xxxxx.ngrok.io` (no protocol) |

The tunnel address also appears in the app's `.env` file, which the server loads with `require('dotenv').config()`. There, `ZOOM_APP_REDIRECT_URI` holds the ngrok URL followed by `/auth`, next to `ZOOM_APP_CLIENT_ID`, `ZOOM_APP_CLIENT_SECRET`, `SESSION_SECRET` and `ZOOM_HOST` (`https://zoom.us`). That file must never be committed, so `.env` and `.env.local` belong in `.gitignore`.

## The paid plan

The guide's tip is to get ngrok's paid plan, which it prices at $8 per month, for a stable subdomain such as `https://myapp.ngrok.io`.

## Choosing

The free tier works if you accept re-entering the four Marketplace values after each ngrok restart. The paid plan is the guide's suggestion for keeping the address the same between restarts.